**Q: The compiler refuses when I assign `resp.Content` from a Claude beta reply to my next request's assistant message. Aren't response blocks and request blocks the same thing in the C# SDK?**

They are separate types. A reply from `client.Beta.Messages.Create` contains `BetaContentBlock` items, while a request message is built from `BetaContentBlockParam` items. A `BetaContentBlock` is not assignable to `BetaContentBlockParam`, which explains the error. The Anthropic C# SDK also has no `.ToParam()` method to convert one into the other.

What works is passing each response block's JSON to the param type's constructor:

```csharp
new BetaContentBlockParam(block.Json)
```

Applying that to every block in the reply produces content you can send back to Claude, and it keeps thinking and compaction blocks intact.